**When does a Claude Enterprise member's spend limit reset?**

*Is it a rolling 30 days, or can I make it weekly?*

Neither. In the Claude Enterprise Spend Limits API, the `period` field names the recurring window over which a limit is enforced and after which spend resets. The one supported value is `monthly`, and monthly spend resets at 00:00 UTC on the first day of each calendar month.

The period is also part of a limit's identity: each spend limit is identified by its `(scope, period)` pair, where the scope says whom the limit covers, such as one user. Although `monthly` is the only value supported, write your client to treat `period` as an open set, so an unfamiliar value doesn't break it.